The Zoom Video SDK for Web is a JavaScript library for custom video applications in the browser. As described by the `video-sdk/web` skill in the Zoom plugin for Claude, it provides session management (joining and leaving sessions), starting and stopping the camera and microphone, sharing of screens or browser tabs, cloud recording to Zoom cloud, and live streaming to RTMP endpoints. It also offers in-session chat, a command channel for custom command messaging, live transcription (real-time speech-to-text), subsessions (breakout rooms), a collaborative whiteboard, and virtual backgrounds using blur or a custom image.